**We pick a tenant with an `X-Environment: staging` header on one hostname. Will the MCP Inspector send that header during OAuth too, or only on MCP calls?**

It sends it during OAuth as well, provided the request goes to that server's own origin. The MCP Inspector adds a server's custom `headers` to protected-resource and authorization-server discovery, client registration, the code exchange, refresh and revocation. Your MCP endpoint and the OAuth endpoints beside it therefore stay consistent.

The headers are never sent to any other origin. An authorization server elsewhere was named by the server under test, not by you, and custom headers often carry credentials.

Even on the same origin, a header the request already sets is never replaced, and `Authorization`, `Cookie` and the framing and content-negotiation headers are never copied.